**Non-standard metadata on a Server Card, and what does not belong there**

Non-standard metadata, such as a vendor's installation hints, has a home in an MCP Server Card, the pre-connection discovery document for remote Model Context Protocol (MCP) servers. A server's MCP capabilities and its negotiated extension support do not belong in that home, because SEP-2127 (Final, created on 2026-01-21) rules it out as a substitute for standardized capability or extension fields. The place in question is the card's namespaced `_meta` data.